**Porting notes: GitHub mounts in Claude Managed Agents across SDK languages**

Teams often prototype a Claude Managed Agents (beta) integration in Python and then move it to Java, PHP, C# or Go. The Python version of mounting a repository passes it in `resources` when the session is created, with `agent` and `environment` already made:

```python
session = client.beta.sessions.create(
    agent=agent.id,
    environment_id=environment.id,
    resources=[
        {
            "type": "github_repository",
            "url": "https://github.com/org/repo",
            "mount_path": "/workspace/repo",
            "authorization_token": "ghp_your_github_token",
        },
    ],
)
```

Several names change spelling:

| Python | Java | PHP | C# | Go |
| --- | --- | --- | --- | --- |
| `authorization_token` | `authorizationToken` | `authorizationToken` | `AuthorizationToken` | `AuthorizationToken` |
| `mount_path` | `mountPath` | `mountPath` | `MountPath` | `MountPath` |
| `allowed_hosts` | `allowedHosts` | `allowedHosts` | `AllowedHosts` | `AllowedHosts` |
| `allow_mcp_servers` | `allowMcpServers` | `allowMCPServers` | `AllowMcpServers` | `AllowMCPServers` |

The last row deserves care: PHP and Go capitalize `MCP` fully, while Java and C# write `Mcp`.

What each field means does not change with the spelling:

- The token field is optional. It holds the GitHub token that clones the repository and pushes to it, and API responses do not return it.
- The mount path is optional too. It is a directory under `/workspace`, and leaving it out clones into `/workspace/<repo-name>`.
- The two remaining names belong to the environment's networking rather than the resource. When the environment is `limited` and the agent declares an MCP server, such as GitHub's, whose host is absent from the allowed hosts, session creation returns a 400 error. Setting the allow-MCP-servers flag to `true` removes the check.